**`always_ask` holds its own call, so attach it to the action**

`always_ask` on a tool makes that tool's call wait for your decision. In a Claude Managed Agents session with async tools, nothing else waits with it: the agent continues its other work and can reach the same goal another way before you answer. The setting therefore goes on the tool that performs the sensitive action. The alternative is an approval check inside your own code that performs the action. A separate custom tool that asks a person does not stop the agent's other work.